**Q: I'm new to this. If I want to know whether people online like my company right now, what would I ask Claude once the Brand24 app is added?**

The Brand24 listing in the Claude marketplace suggests asking "What's the current sentiment around my brand?" Sentiment here means how people feel about the brand. According to the listing, that question gives you two things. It shows you how people feel, and it identifies the topics that are driving the positive or negative conversations, so you see the subjects behind the mood. Claude's answer is based on your Brand24 data.